**Maintenance window for the 0.20.0 upgrade**

A maintenance window is the planned period of downtime that an upgrade of self-hosted Claude Managed Agents to 0.20.0 requires. The server is unavailable for as long as the releases are being switched. The upgrade also carries a migration, meaning a change to the database schema, and that change can't be undone. As a result, a rollback might only be possible by restoring a backup, and everything written after the backup was taken is then lost.